**Decision guide: whether to subscribe, and with which aspect**

An app that displays screen shares with the Zoom Video SDK on Windows calls `subscribeWithView` on a share canvas to have the SDK render the share into a window. The `ScreenShareManager` C++ example in the partner-built Zoom plugin decides when to make that call, and with which video aspect, by answering three questions.

**Whose share has started?** The class fetches the session with `sdk_->getSessionInfo()`, fetches the local user with `session->getMyself()`, and compares that pointer with the user who is sharing. A match means the share is the app's own. The app is the sender in that case, so the example skips the subscription on Start.

**Which type of share has a remote user started?** The `ZoomVideoSDKShareType` determines the aspect passed on Start:

- For `ZoomVideoSDKShareType_Camera`, the example picks `ZoomVideoSDKVideoAspect_PanAndScan`, on the view that pan-and-scan might suit a camera share.
- In every other case it keeps the default, `ZoomVideoSDKVideoAspect_Original`.

**Does a resumed share need a new subscription?** On `ZoomVideoSDKShareStatus_Resume`, two conditions must both hold. The share has to be in the tracked list already, and its `isSubscribed` flag has to be false:

```cpp
auto* sub = FindSubscription(action);
if (sub && !sub->isSubscribed) {
    IZoomVideoSDKCanvas* canvas = action->getShareCanvas();
    if (canvas) {
        canvas->subscribeWithView(mainShareWindow_, 
            ZoomVideoSDKVideoAspect_Original);
        sub->isSubscribed = true;
    }
}
```

Here `action` is the `IZoomVideoSDKShareAction*` for the stream, and `FindSubscription` returns its tracked record or `nullptr`. An untracked share, or one that is still subscribed, gets no new call. The Resume path does not check the share type and always passes `ZoomVideoSDKVideoAspect_Original`.